**Which span covers a whole turn, prompt to response?**

When you open a Claude Agent SDK trace and want everything that happened between a prompt coming in and the answer going out, look for the parent that encloses the rest. Model calls (`claude_code.llm_request`), tool invocations (`claude_code.tool`) and hook runs (`claude_code.hook`) all sit beneath it as children. That enclosing span, one per turn of the agent loop, is named `claude_code.interaction`. Tracing remains a beta feature, so the naming is not guaranteed across releases.